**Renewal succeeded, but some pods or hosts lag behind**

The log says `certificate renewal completed successfully`, yet parts of a Claude Enterprise MCP tunnel install still need attention. Added Docker Compose hosts get the server certificate as a copy from the first host, so copy the fresh one to them. Helm pods that remain in `Init` need deleting, which makes them restart. These actions put the renewed certificate in use.